The first test message to a bookshop's new help chat comes back complaining that `MODEL` is not defined. The developer pasted the `ChatBot` class from Anthropic's example customer support agent into `chatbot.py` and left the commented-out import line at the top untouched.

That example, which uses the Anthropic Python SDK, keeps its settings in a separate `config.py`. The model name is set there:

```python
# config.py
MODEL = "claude-opus-5-6"
```

`chatbot.py` pulls in four names from that file: `IDENTITY` (the system prompt), `TOOLS` (the tool definitions for Claude's client-side tool use), `MODEL`, and `get_quote` (the function the application runs when Claude requests that tool).

```python
# chatbot.py
from config import IDENTITY, TOOLS, MODEL, get_quote
```

With the import active, `messages.create` receives `model=MODEL`, `system=IDENTITY` and `tools=TOOLS`. The bookshop would swap `get_quote` for its own function.